A developer runs a price-monitoring agent for an online furniture shop. The agent's script calls a custom tool, one that the shop's own code answers, to fetch competitor prices. Along with the result, the client sends a new instruction: from now on, report prices in euros. The developer expected the agent to read the fetched prices first and apply the instruction afterward, but that order isn't promised.

In a Claude Managed Agents session with async tools (beta, header `managed-agents-2026-04-01`), a `system.message` event sent with a call's result can take effect before the agent reads the script's output. The euro instruction might already be in force when the agent sees those prices. The developer should word the `system.message` so that it makes sense whether or not the agent has read that output yet.